Model swapping is the riskiest way to save money in a Claude app that has no eval, meaning no means of measuring output quality. The no-eval cost checklist accordingly puts it last. Six levers come before it, in this order: caching, input trimming, agent-loop hygiene, output, batch and effort. This ranking applies only without an eval. An app that has one explores model and effort early.